**Q: What does Efficient mode actually change? I'd like lower costs in the unified Claude experience, but I'm worried it would also restrict our engineers in Claude Code.**

It won't touch Claude Code, because Efficient mode for the new unified Claude experience doesn't affect other products. That experience, shown as Chat and Cowork unified in Enterprise admin settings, combines chat and Cowork in one conversation. With Efficient mode on, org members can use only Sonnet and Haiku models in it, and new sessions start on Claude Sonnet 5.5 at low effort. That starting point can change: as lower-cost models become available, Anthropic may update the default model and effort level to keep the best balance of performance and cost.